`claude_code_hide_managed_environments`, `claude_code_allow_session_pool_moves` and `claude_code_disable_anthropic_compute` are three update types that the Claude Compliance API uses for Claude Code organization settings. They correspond to the hide managed environments setting, the allow session pool moves setting and the disable Anthropic compute setting. `GET /v1/compliance/activities` returns them in the `updates` array of a `ClaudeOrganizationSettingsUpdated` activity. Their optional `current_value` and `previous_value` fields are boolean or null.

```json
{
  "type": "claude_code_disable_anthropic_compute",
  "current_value": true,
  "previous_value": false
}
```